When one related entity's receivable does not equal the other's payable, several explanations are worth checking. Did both entities apply the same foreign exchange (FX) rate and the same period-end cut-off practice? Has only one of them recorded the transaction so far? Was a balance misclassified between intercompany and third-party? Is any amount disputed, or any payment unapplied? These questions match the five common causes of intercompany differences named in the `reconciliation` skill of Anthropic's finance plugin, published in the anthropics/knowledge-work-plugins repository on GitHub.